**Does a cloud sandbox start out empty?**

*First time setting up Claude Managed Agents. I assumed I'd get a bare Linux box and have to install every interpreter, database and utility myself before the agent can do anything useful.*

It isn't bare. Cloud sandboxes in Claude Managed Agents (beta), the containers used by environments with `type: cloud`, arrive with common language runtimes, databases and command-line tools already installed. The Cloud sandbox reference lists everything included, so check it before adding dependencies.

For something that isn't preinstalled, the environment's `packages` field installs packages before the agent uses the sandbox. When the environment uses `limited` networking, specifying `packages` also requires `allow_package_managers` set to `true` in `networking`.